**Validating MCP writes across all servers in Claude Code**

One hook can check write operations from every MCP server. Since MCP tools are named `mcp__<server>__<tool>`, a wildcard in the server position followed by `write` catches each tool whose name starts with that word: `mcp__.*__write.*`. It can share the `PreToolUse` event with other matcher groups, such as one that logs memory server activity through `mcp__memory__.*`.

```json
{
  "hooks": {
    "PreToolUse": [
      {
        "matcher": "mcp__.*__write.*",
        "hooks": [
          { "type": "command", "command": "/home/user/scripts/validate-mcp-write.py" }
        ]
      },
      {
        "matcher": "mcp__memory__.*",
        "hooks": [
          { "type": "command", "command": "echo 'Memory operation initiated' >> ~/mcp-operations.log" }
        ]
      }
    ]
  }
}
```